Large pastes, tool results, and attachments can push a Claude Code request over a size ceiling that has nothing to do with the context window. The API allows a raw request body of up to 32MB, measured before the content is tokenized, and that cap stands apart from the context window limit. When a request body exceeds it, Claude Code reports the error `Request too large (max 32MB)`.